**The opening steps of `process_user_input`**

`process_user_input(user_input)` handles each incoming customer message in the `ChatBot` class of Anthropic's customer support agent guide. It adds the message to `session_state.messages`, sends the complete history to Claude with `max_tokens=2048`, and checks the outcome. The helper `generate_message` wraps the Anthropic Python SDK call and reports failures as a dictionary with an `"error"` key, which becomes a returned string here.

```python
self.session_state.messages.append({"role": "user", "content": user_input})

response_message = self.generate_message(
    messages=self.session_state.messages,
    max_tokens=2048,
)

if "error" in response_message:
    return f"An error occurred: {response_message['error']}"
```